**Decision guide: from recommended pattern to next command in the code-modernization plugin**

An assessment written by the `modernize-assess` command of the code-modernization plugin for Claude Code ends with a Recommended Modernization Pattern. Claude picks one of six patterns: Rehost, Replatform, Refactor, Rearchitect, Rebuild or Replace. The choice comes with a one-paragraph rationale and the plugin command that the recommendation routes to. The routing follows the kind of move involved.

**Is the system moving to a newer version of the same technology, or of its supporting platform?** The route is `uplift`.

**Is it being rewritten in another technology, piece by piece?** The route is `transform`.

**Is it being rebuilt on a new architecture?** The route is `reimagine`.

**Is it being moved as is?** That is Rehost. No code changes, so no build command applies, and the assessment is to say so. The analysis remains useful: `map`, `harden` and the `preflight` build check show what the move must carry along.

**Is the organization buying or adopting a product instead?** That is Replace, which also changes no code and has no build command. Here `extract-rules` is the useful step, because it turns what the system does into the acceptance criteria that a replacement is judged against.

| Kind of move | Build command | Other commands named |
|---|---|---|
| Newer version of the same technology or its platform | `uplift` | |
| Piece-by-piece rewrite in another technology | `transform` | |
| Rebuild on a new architecture | `reimagine` | |
| Rehost | none | `map`, `harden`, `preflight` |
| Replace | none | `extract-rules` |